A tooling engineer submits a marketplace entry whose plugin is declared through a command rather than a repository address. The CI run rejects it, and he asks the maintainer what would let it through.

The maintainer has to add the plugin's name to the `command-exempt` input of the `validate-plugins` action from anthropics/claude-plugins-community. That input, empty by default, names the plugins allowed to use a `{"source":"command"}` source. Command sources that are not listed still fail.

A listed name skips two things: invariant I5, the policy rule requiring a pinned SHA, and step 30, which clones and validates external plugins. A restriction remains under invariant I9, the rule against shell metacharacters. The value of `source.command` must be plain space-separated words made only of the characters `[A-Za-z0-9._/=:-]`, so a command containing any other character would not meet the rule.